**`use_bedrock`, `use_vertex` and `use_foundry`**

`use_bedrock`, `use_vertex` and `use_foundry` are three optional inputs of the Claude Code Base Action (`anthropics/claude-code-base-action@beta`), the GitHub Action that runs Claude Code within a workflow. `use_bedrock` makes the action use Amazon Bedrock, `use_vertex` makes it use Google Vertex AI, and `use_foundry` makes it use Microsoft Foundry. In all three cases the provider is used with OIDC authentication. Each input has the default value `'false'`, so none of the three providers is selected unless the workflow step enables it.